**Questions and answers: Wain Kellum of Canto on agents, risk, and profit**

Wain Kellum is the CEO of Canto, whose digital asset management software helps organizations organize, find, and share brand content. These answers summarize what he told Anthropic in a "Voice of the CEO" interview about Canto's agents on Claude.

**What product development work did Canto's agents take on?**
Kellum said they were working on code reviews, UX (user experience) tasks, and QA (quality assurance) tasks. In his view this made the company move faster; his phrase was that it "increases our velocity."

**What did he think agents change about company economics?**
Every company he has been part of, he said, has needed to become more profitable as it scales. What he sees as newly possible, especially as agents get smarter and more autonomous, is a level of profitability at scale that didn't seem realistic before. He argued that a company can reach it while still investing heavily in product innovation.

**Did he acknowledge risks?**
Yes. Canto was still working out governance, guardrails, and security. Kellum said that as agents make real decisions, the company needs to know which guardrails apply and who owns them. He added that agents with access to Canto's systems and data are a new attack surface.

**Where would he tell another CEO to start?**
With personal, hands-on building. His reason was that "you can't lead a change you haven't felt," so a CEO should become a builder first.